A security engineer at a cosmetics retailer has to decide how an Anthropic-hosted shopping agent will authenticate to the company's tool server, and how each request will be tied to a particular customer.

The README of storefront-mcp-server in anthropics/commerce-agents, the MCP server that such an agent calls, says to put the server behind HTTPS with a credential registered in a Managed Agents vault, which is where the hosted agent's credential for the MCP connection comes from. It gives two arrangements. One uses a vault credential per customer session. The other uses a service credential plus a signed customer claim that your gateway verifies on each request.

Either arrangement fits the README's rule for production: the server derives the customer from the authenticated request, and a user id is never a tool argument. If he picks the second, his gateway must check the claim every time.